A hookify rule is a markdown file with YAML frontmatter, read by the hookify plugin in Anthropic's claude-plugins-official repository. Each rule defines two things: the patterns to watch for, and the message to show when those patterns match. Rule files are stored in the `.claude` directory under a fixed naming scheme in which the rule's name sits between the `hookify.` prefix and the `.local.md` suffix:

```
.claude/hookify.{rule-name}.local.md
```